# Questions and Answers About Headstart and Claude

**What is Headstart?**
It is an AI-native software development company and the subject of an Anthropic customer case study for the Claude Platform. The case study says Headstart delivers enterprise software projects with Claude in weeks where they would have taken months.

**What results does the case study report?**
Three are listed: development that is 10-100x faster, a 90-97% share of client code written by Claude, and project timelines reduced from months to weeks.

**How does Headstart handle clients with sensitive data?**
Data privacy is paramount for its enterprise clients in industries like healthcare and financial services. According to the case study, the team works with entire codebases through Claude's projects feature while maintaining the security these clients require.

**How does the company intend to grow?**
Headstart's goal is to stay "AI-native" as it expands. It wants tools like Claude to sustain exponential productivity gains, so that output does not scale linearly with headcount.

**What does its co-founder expect software work to look like?**
Nicole Hedley envisions AI taking over implementation details while humans concentrate on high-level problem solving and innovation. "I have this picture of the AI coding and people doing the fun stuff like having conversations, solving problems, and whiteboarding," she said. She also believes traditional coding environments could potentially be eliminated, asking: "If the AI is truly coding, it doesn't need a coding editor, so what does that look like?"